While preparing an internal talk on her team's tooling, a developer advocate named Noor needs a date: when did Anthropic's guidance on writing Claude Code slash commands first appear in the plugin-dev toolkit, and what did it contain then?

The version history in the command-development skill's README answers this. Version v0.1.0, dated 2025-01-15, was the initial release. It included basic command fundamentals, a reference for frontmatter fields (the YAML settings at the top of a command file), and 10 simple command examples. The entry describes that release as "Ready for plugin-specific pattern additions".

On her slide, Noor can give v0.1.0 and 2025-01-15 as the starting point, list those three contents, and note that the entry treated plugin-specific patterns as additions still to come. v0.1.0 is the only entry in that version history.